**Which permissions does Anthropic use to write retained data into our Enterprise Frontier Safeguards S3 bucket?**

Those writes go through the ingest role, whose policy in Claude Platform's Enterprise Frontier Safeguards (EFS) Terraform setup file is named `anthropic-ingest`. It has two statements.

`WriteSlabAndMedia` allows `s3:PutObject`, `s3:AbortMultipartUpload` and `s3:ListMultipartUploadParts` under `slab/`, `media/`, `safeguards-data/slab/` and `safeguards-data/media/`.

`EncryptThroughS3` allows `kms:GenerateDataKey` and `kms:Decrypt` on the bucket's KMS key. A `kms:ViaService` condition, set to the S3 service in the bucket's region, limits that grant to use through S3, so it doesn't cover direct calls to KMS. Nothing in this policy grants `s3:GetObject` or an object delete action.